**From PDF pages to billable tokens: a textbook passage**

A contract that arrives as a PDF passes through two conversions before its input cost on the Claude API is known: from pages to clean text, and from text to tokens, the units in which usage is priced.

The first conversion is data preparation. Anthropic's Python example for legal summarization extracts text with `pypdf` and cleans it in two passes:

```python
import re

import pypdf

reader = pypdf.PdfReader(pdf_file)
text = "\n".join([page.extract_text() for page in reader.pages])
text = re.sub(r"\n\s*\d+\s*\n", "\n", text)
text = re.sub(r"\s+", " ", text)
```

The pages are joined with newlines, the first substitution deletes page numbers, and the second collapses runs of whitespace into single spaces.

The second conversion has an empirical reference point. When Anthropic sent its sample sublease agreement with a summarization prompt, the request consumed about 105,000 input tokens on Claude Opus 5.5 and about the same on Claude Haiku 5.5, or roughly one token for every 2.8 characters. Anthropic applied that rate to a 300,000-character agreement and used 108,000 input tokens as its estimate.

Token totals of this size matter especially on Claude Haiku 5.5, because its price depends on prompt length:

| Prompt length | Input, per million tokens | Output, per million tokens |
| --- | --- | --- |
| At or under 100,000 tokens | $0.10 USD | $0.50 USD |
| Over 100,000 tokens | $0.50 USD | $2.50 USD |

A prompt of exactly 100,000 tokens falls in the cheaper row, while the 105,000-token sample falls in the long-prompt row. The 2.8-character rate came from one agreement and is only approximate. To learn which row a particular document belongs to, run token counting with the model set to `claude-haiku-5-5`.